"Our engineers spend their time on harder problems now because we trust Claude with the execution." The speaker is League CEO and Co-founder Dan Galperin, answering Anthropic's question about why his healthcare software company picked Claude. Two reasons came first in his answer. One was breadth: Anthropic's offering spans research, brainstorming, execution, validation, design, security and more, the full arc of healthcare tech work. The other was MCP, which links it to dozens of tools that League relies on daily.